**The example automation script in the webapp-testing skill**

The example automation script in Anthropic's webapp-testing skill contains only Playwright logic, because `with_server.py` manages the servers automatically. It imports `sync_playwright` from `playwright.sync_api`, launches headless Chromium, opens a new page, goes to `http://localhost:5173`, waits for `networkidle` and closes the browser at the end.

```python
from playwright.sync_api import sync_playwright

with sync_playwright() as p:
    browser = p.chromium.launch(headless=True) # Always launch chromium in headless mode
    page = browser.new_page()
    page.goto('http://localhost:5173') # Server already running and ready
    page.wait_for_load_state('networkidle') # CRITICAL: Wait for JS to execute
    # ... your automation logic
    browser.close()
```